Where do an agent's files, repos and memory stores get attached in Claude Managed Agents? They are resources, attached at startup to the same object that holds references to MCP credentials in the form of vault IDs. The exchange of events in and out, which makes up the conversation, belongs there too. The object that holds all three is the session (`/v1/sessions`).